**Our gateway's body limit is fixed and another team owns it. How do we keep big uploads from breaking Inference hooks?**

Lower **Largest file size (MB)** until file frames stay below what your AI security server accepts. The preferred fix is making the server accept the full request size, and lowering the limit is the fallback when that isn't possible.

The risk arises in Claude Enterprise file checks (beta) when **Send file content** is on. Each HTTP `413` for a large request body counts as a failure, and repeated large uploads can trip the Inference hooks circuit breaker, which stops checks of every kind. Prompts are affected along with files: both then fail or pass uninspected, according to your **Failure handling** setting.